**Q: Do new versions of a Claude Enterprise plugin need manual promotion by default? I see `servedVersionPinned` in the Java SDK and can't tell what it starts as.**

It starts as `false`. In the Plugins API the field is `served_version_pinned`, spelled `servedVersionPinned` in the Java and PHP SDKs and `ServedVersionPinned` in the C# and Go SDKs. While it is `false`, the served version (the one members get) normally follows the newest version, with no promotion step.

"Normally" matters: when content scanning is on, a version saved in claude.ai or stored by a Git synchronization might wait for its scan before being served. Also, once an organization-owned plugin becomes pinned, for example because you chose a version through the API, it can't be unpinned.